Attaching to channels by name uses a rule that covers many Slack channels to attach a Claude Tag Bundle, a named set of access such as connectors and repositories. The Claude Tag API doesn't report this kind of attachment among the Bundle's targets, which show only channels and workspaces. An audit therefore has to look in claude.ai for Bundles attached through such a rule. The API is a beta available only to Claude Enterprise organizations.